**What order of calls gets me a gap-free, duplicate-free event log for one Managed Agents thread?**

Stream, then list, then deduplicate:

1. Open the thread's stream at `/v1/sessions/{session_id}/threads/{thread_id}/stream`.
2. List the thread's events.
3. Skip every streamed event whose `id` the list already returned.

Two behaviors of Claude Managed Agents (beta) make both calls necessary. A session thread's stream doesn't replay earlier events, so streaming alone misses whatever happened before you connected. Listing alone isn't enough either: just after `session.thread_created`, a workflow run thread's event list can come back empty, because the server writes the thread's first event after that one. With the stream already open, later events reach you there.